Updating or reinstalling Claude Code globally with npm involves moving the old package directory aside, and that rename can fail with "directory not empty". Recovery starts with removing the directory shown on the `npm error path` line and any neighboring `.claude-code-*` leftovers from interrupted runs. Next, reinstall and verify:

```bash
npm install -g @anthropic-ai/claude-code@latest
claude --version
```

A working install prints a version such as `2.1.211 (Claude Code)`. On npm 12, reinstall through the native installer or the `allow-scripts` steps instead. npm reports this failure under the code `ENOTEMPTY`.